**Q: Am I right that `createHeaderBanner` in the S&P Global tear-sheet skill gives back two elements rather than one?**

Yes. In the tear-sheet skill of the S&P Global plugin (anthropics/financial-services), `createHeaderBanner` returns an array of two docx elements, `[banner, kvTable]`: a banner paragraph followed by a key-value table. The banner paragraph holds the company name, left-aligned, in bold white text at size 36, which is 18pt because docx-js sizes are in half-points. Its background is the PRIMARY color, 1F3864, applied with `ShadingType.CLEAR`, and the spacing after it is 0:

```javascript
shading: { type: ShadingType.CLEAR, color: "auto", fill: COLORS.PRIMARY },
spacing: { after: 0 },
alignment: AlignmentType.LEFT,
```